**Credentials per vault**

Each vault in Claude Managed Agents (beta) accepts up to 20 credentials. A vault is the workspace-scoped store that holds secrets and is attached to a session through `vault_ids`. The maximum is among the constraints that cover all credential types, so MCP credentials (keyed by `mcp_server_url`) and environment-variable credentials (keyed by `secret_name`) are both subject to the same per-vault figure of 20.